# Where the work runs: four Claude Code launch flags

The plain `claude` command starts an interactive Claude Code session in the terminal. Four command-line flags send the work somewhere else.

**A cloud session.** `--cloud` followed by a task description creates a new cloud session. The same flag behaves differently when its value is a session ID (one of the form `session_...` or `cse_...`) or a claude.ai/code URL. In that case, used with `-p`, it queues a message into the existing session and creates nothing new.

```bash
claude --cloud "Fix the login bug"
```

**A cloud session on a self-hosted environment.** `--environment <environment-id>` also creates a new cloud session, and that session runs on the self-hosted environment with the given ID. These IDs begin with `ccpool_`. The flag needs Claude Code v2.1.224 or later, and it rejects some flag combinations.

```bash
claude -p "Fix the login bug" --environment ccpool_abc123
```

**The desktop app.** `claude --desktop` opens the Claude Desktop app on the current directory, then exits without starting a terminal session. It requires v2.1.285 or later. It accepts no prompt, and the only general flags allowed beside it are `--verbose` and the `--debug` flags. People with a Claude subscription can also add `--continue`, or `--resume` with a session ID, to open that session in Desktop.

**A background job with no Claude session.** `--exec` runs a shell command as a background job backed by a PTY (pseudo-terminal) in place of a Claude session. To launch one from the shell, pair it with `--bg`, the flag for background work:

```bash
claude --bg --exec 'pytest -x'
```